**Do single-session plugins keep `allowed-tools` in Claude Code?**

Plugins loaded for just one session have ids ending in `@inline`. They lose their `allowed-tools` frontmatter in one specific setup: the Claude Desktop app itself starts Claude Code for a non-cloud Code or Cowork session, that session runs v2.1.305 or later, and the organization's managed settings turn on the restriction (an embedding host's parent settings alone are not enough). In sessions other than those Desktop ones the field is retained, with a plugin named `anthropic-skills` as the exception. The restricting key is `allowManagedPermissionRulesOnly`.